A customer support lead keeps a long prompt in a shared note, and everyone on her team copies it into Claude whenever they need a refund reply formatted the house way. Some paste an old version, and the full text goes in every time. On Claude Enterprise, a skill fits this pattern. A skill is a reusable customization that loads only when a task calls for it. That is less token-intensive than re-sharing the prompt every time, and it is more consistent too. Tokens are the small chunks of text Claude counts as it reads input and writes a response, and under a typical Enterprise agreement they are the measure of pooled consumption. Turning the shared note into a skill therefore works as a reuse lever on spend as well as a way to get steadier results.